**My system prompt tells Claude to stay inside the `src/` folder. Is that enough, or should the text editor tool's `path` values still be checked?**

Check them in code. Each call to the text editor tool on the Claude API (`str_replace_based_edit_tool`, type `text_editor_20250728` for Claude 4 and later models) carries a `path` in its `input`, and your application is what opens that path on your local filesystem.

Validate file paths to prevent directory traversal, which is a path that leads outside the directory you meant to expose. All four commands, `view`, `str_replace`, `create` and `insert`, take a `path`, so the validation belongs in front of reads as well as writes. Pair it with permissions checks, and create backups before making changes.